Who in the company can kill an old installation key? A developer at a solar-panel installer asks this while preparing to migrate the early connection between Claude and the job-scheduling system. The cluster is the developer's to manage, but the key that was used to install the software isn't revoked from there.

The connection is a research preview MCP tunnel in Claude Enterprise, and the credential is a Tunnels API key. Revoking it is a job for an Owner, which means someone with the Owner or Primary Owner role. The developer's message to that person can list the exact clicks:

1. Open **Organization settings > Tunnels**.
2. Find **Tunnels API**.
3. Click **Manage keys** and revoke the key.

This should happen before the migration starts and again after any later use of such a key.